To pre-approve `git commit` in Claude Code, whether or not arguments follow, while leaving `git commit-tree` unmatched, put a space before the asterisk in the rule:

```text
Bash(git commit *)   matches git commit with or without arguments
Bash(git commit*)    also matches git commit-tree
```

Dropping the space widens the match to a second git command. Both patterns are written in permission rule syntax, which is the format accepted by the `--allowedTools` flag.